`Anthropic\Lib\Tools\BetaRunnableTool` defines a tool for the beta tool runner in the Claude API's PHP SDK, the helper that runs tools when Claude calls them. Its constructor takes two named arguments. `definition` is an array holding the tool's `name`, `description` and `input_schema` (a JSON schema), and `run` is the closure that carries out the tool.

```php
use Anthropic\Lib\Tools\BetaRunnableTool;

$calculateSum = new BetaRunnableTool(
    definition: [
        'name' => 'calculate_sum',
        'description' => 'Add two numbers together.',
        'input_schema' => [
            'type' => 'object',
            'properties' => [
                'a' => ['type' => 'number', 'description' => 'First number'],
                'b' => ['type' => 'number', 'description' => 'Second number'],
            ],
            'required' => ['a', 'b'],
        ],
    ],
    run: fn (array $input): string => (string) ($input['a'] + $input['b']),
);
```